**Two actions that now ask first on the web**

Cloud sessions offer no Undo, and rewinding one now prompts the user to confirm, with "Don't show again" available to dismiss the prompt for good. Regenerating or deleting the API token of a scheduled task also requires a confirmation. Anthropic added both prompts to Claude Code on the web in version 2.1.334.